Lena maintains a small game engine and has Claude working on five things. She tracks them in a text file: what each job is, whether it's stuck, and when she started it. The file is stale within minutes.

Agent view in Claude Code, a research preview feature, replaces that file. She opens it from her shell:

```bash
claude agents
```

It takes over the whole terminal and lists every background session grouped by state. Pinned sessions and those that need her sit at the top. Each row gives the session's name, its current activity and its age.

The age counts from the moment the session was created. Once a session finishes, the number stops advancing and stays at the length of the run, so a completed row tells Lena how long the work took.